**Worked example: reading an `only` list on a Bedrock agent**

An engineer uses the Anthropic Terraform provider's `anthropic_beta_bedrock_agent` data source to inspect a Managed Agents agent on Amazon Bedrock. She wants to know which custom tools can supply URLs to the agent's web_fetch tool. The relevant read-only path is this one:

```text
tools.agent_toolset_20260401.configs.web_fetch.url_sources.client_tool_results
```

That attribute states which custom tools' results contribute URLs that may be fetched. Had it never been set, it would be null, and the results of every custom tool would be allowed.

Suppose it is set, and its `only.tools` list has a single entry whose `name` is `lookup_order`, a made-up custom tool name. Because `only.tools` lists the tools whose results contribute, URLs returned by `lookup_order` may be fetched, and the results of other custom tools do not contribute.

Next she notices that the custom tool is really called `Lookup_Order`. The `name` string is compared exactly, with upper and lower case letters treated as different, so the entry `lookup_order` does not match that tool. The same exact comparison applies to names in the sibling `except.tools` list.

She then checks the limits on the list. An `only.tools` list holds between 1 and 128 entries, and each entry must have a different name. One entry is within range, while two entries both named `lookup_order` would break the rule.

Her last question is how an agent would allow no custom tool's results at all. An empty `only.tools` list is rejected, so "none" is the form used for that case.